**Search scope of the Glean connector**

The Glean connector for Claude, according to its Claude marketplace listing, lets Claude search across all of an organization's connected data sources. The listing names documents, wikis and code repositories as examples and adds "and more", so those three are not a complete list. The scope is defined by connection: the search covers the data sources that the organization has connected.